**Q: I'm new to MCP and keep seeing `resultType` in responses. Which values can it have, and what does each one mean?**

The `resultType` field tells a client what kind of result a message contains. The Model Context Protocol proposal SEP-2322, "Multi Round-Trip Requests" (created 2026-02-03), defines its type in TypeScript:

```typescript
export type ResultType =
 | "complete"
 | "input_required"
 | string;
```

A value of `"complete"` means the request finished successfully and the result holds the final content. A value of `"input_required"` means the request is incomplete and the result holds an `InputRequiredResult`, the object through which a server asks the client for more input. The open `string` member leaves room for extensions to add values. This reflects the design as accepted; the current MCP specification has the authoritative requirements.